**Remote Control error messages in Claude Code**

Remote Control error messages were improved in Claude Code 2.1.178 (June 15, 2026). Connection failures began showing a persistent red "/rc failed" indicator in the footer. The "not yet enabled" error also became more specific, explaining which of four causes applied: a gate, a check failure, stale entitlement or org policy.